A public library's cataloguing tool prints a small card for each worker: name, instructions, agent version. For some workers the version is blank, and the developer suspects a bug.

The blank is expected in Claude Managed Agents (beta). On a thread of a dynamic workflow run, the `agent` field has one of two shapes, depending on where the agent came from.

An agent listed in `workflows.predefined_agents` appears as its snapshot, just as on a thread the coordinator delegated to a roster agent. Only `workflow_run_id` tells those two threads apart.

An inline agent, one the workflow itself defines, has `type: "inline"` and shows the `name`, `description` and `system` the workflow gave it. Its other fields show what it runs with. It has no `id`, `version` or `multiagent`, so the card should check for `type: "inline"` and drop the version line for such workers.